**Claude Mythos 5.2, 5.1 and 5: platform coverage for background compaction**

Claude Mythos 5.2, Mythos 5.1 and Mythos 5 have uneven coverage for background compaction, the Messages API beta that summarizes while a conversation goes on.

- All three: Claude API, Claude Models on Google Cloud (Google managed), Microsoft Foundry (hosted on Anthropic)
- Mythos 5.1 and Mythos 5 only: Amazon Bedrock
- Mythos 5.2 and Mythos 5.1 only: Amazon Bedrock (bedrock-runtime)
- No Mythos model: Claude Platform on AWS, Microsoft Foundry (hosted on Azure)